A quiet stretch before any reasoning summary appears in a Claude Messages API stream can be normal, even with `display: "summarized"` set in the `thinking` parameter. During that wait, a client might receive `thinking_delta` events that contain no text. The timing depends on the model: some stream the summary while thinking, and others send it once reasoning is over. Claude Opus 5.6 and Claude Sonnet 5.6 are in the second group.